`contactsResearched` and `recordsActioned` are two rep-activity metrics defined in the manager-report skill of the partner-built Common Room plugin, in the GitHub repository anthropics/knowledge-work-plugins. `contactsResearched` counts the contacts a sales rep viewed, opened profiles of, copied the email or phone of, or emailed. `recordsActioned` counts the records a rep messaged, sent somewhere, changed segment status on, or completed a task for. Each metric can be grouped by `rep`, `team` or `segment`, or by a pair of these. A per-rep breakdown uses this grouping:

```
groupBy: ["rep"]
```